**I told a colleague that some labels in their Claude eval might be stale and they did nothing with it. What was missing?**

Specifics and evidence. "Some labels may be stale" gives them nothing to open or check. An actionable finding points at the file, function, case ID or transcript line where the problem shows up. Compare this version: "Case 14's expected answer looks stale - the library changed its default in v3." It names the exact case and gives the reason the expected answer may no longer be right, so your colleague can go straight to it and decide. Apply the same standard to findings about the runner or the grader by naming the function, and to findings about a run by citing the transcript line.